**How do I get Zoom Video SDK frames into a Qt app on Linux?**

The SDK Wrappers and GUI Integration guide in the partner-built Zoom plugin (in the anthropics/knowledge-work-plugins repository) does it with a delegate class. Its `VideoCallback` derives from `IZoomVideoSDKRawDataPipeDelegate` and overrides `onRawDataFrameReceived`, which receives each frame as a `YUVRawDataI420*`. Inside the callback, the guide's helper `convertYUV420ToRGB` turns the raw YUV buffer into a `QImage`, Qt's image type, using the frame's buffer, width and height:

```cpp
class VideoCallback : public IZoomVideoSDKRawDataPipeDelegate {
public:
    void onRawDataFrameReceived(YUVRawDataI420* data) override {
        QImage frame = convertYUV420ToRGB(data->getBuffer(), 
                                           data->getWidth(), 
                                           data->getHeight());
        // then update the widget on the Qt main thread
    }
};
```

Once converted, the `QImage` is ready to be handed to the app's `QtVideoWidget` for display.